**Forgot one workspace in the allowlist**

*Hypothetical before I hit save: four Claude workspaces use our AWS KMS key and I only list three in the workspace condition. What happens to the fourth?*

The fourth workspace can't use the key. In an AWS KMS key policy for Anthropic CMEK (customer-managed encryption keys), the workspace condition allows only the workspaces it names, and being in the same Anthropic organization doesn't make up for a missing entry.

Before saving, collect the compartment ID of every workspace that uses the key, all four in your case, and put each one in the `kms:EncryptionContext:anthropic:compartment_uuid` array. Since your workspaces already use the key, note as well that a key already protecting data needs one more statement beyond the conditioned `AllowAnthropicCMEKCrypto` statement.